**The Seismic plugin for Claude has three tools, right? What are they called?**

Three is correct. The Claude marketplace listing for the Seismic plugin, also called the Seismic MCP Connector for Claude, names these tools:

- `generative_search_for_retrieving_contents`
- `generative_search_for_answer_or_summary`
- `generate_livesend_link`

The first two share the prefix `generative_search_for_`, which matches the plugin's stated purpose of connecting Claude to Seismic MCP for generative search. Going by their names, one is for retrieving contents and the other is for an answer or a summary. The third tool breaks the pattern: it starts with `generate_` rather than `generative_`, and its name points to creating a link instead of running a search.